**Replies didn't speed up on a Sonnet session**

You asked for fast mode in a Slack thread where Claude Tag was running Sonnet or another non-Opus model, got a confirmation, and output is no quicker. Check the wording of that confirmation. A successful move to Opus, which fast mode depends on, is reported with the new model's name. Its absence means Claude couldn't change the model, for instance because none of your available models is an Opus model. The sign is a `!fast` reply that consists solely of `Fast mode is on for this thread.`